Claude Platform on AWS supports the Messages API, the interface for sending prompts directly to Claude, with a status of Available for all models. It is a platform in its own right and should not be confused with Amazon Bedrock or Amazon Bedrock (bedrock-runtime), which are named separately. The three AWS offerings have the same Messages API support, as do the Claude API, Microsoft Foundry and both versions of Claude Models on Google Cloud.